"No replay on reconnect" is one of the limitations of event deltas, the live previews of response text in Claude Managed Agents (beta). Deltas go to the connection that opted in, and only for as long as it stays open. A reconnect therefore brings back none of them. The limitation holds equally for the session-level stream (`GET /v1/sessions/{session_id}/events/stream`) and for every session thread stream (`GET /v1/sessions/{session_id}/threads/{thread_id}/stream`).